**Why a beta Claude reply cannot be reused directly as request content in C#**

Continuing a conversation means placing Claude's previous reply in the next request. On the beta Messages endpoint, the Anthropic C# SDK does not accept the response blocks as they are, because responses and requests use separate block types with no assignment from one to the other. Looking for a `.ToParam()` helper does not solve it, since none exists in C#. The response type is `BetaContentBlock`, the request type is `BetaContentBlockParam`, and the bridge is the block's `Json` property.

```csharp
using System.Linq;

var paramBlocks = resp.Content.Select(b => new BetaContentBlockParam(b.Json)).ToList();
```